`BetaUserProfilePolicyAttestationParams` is the type in the Claude API's beta User Profiles API for a policy attestation to record, along with how the platform established it. User profiles are the registrations a platform makes for its end customers. The type is a union of two shapes:

```
BetaUserProfilePolicyAttestationParams = BetaUserProfilePolicyAttestationListMatch or BetaUserProfilePolicyAttestationDefinition
```

Its discriminator is the `type` field, which takes only `list` or `policy`.